While debugging a recipe-planning app, a developer wants to change how much the proxy logs and to move it to another listening address. The proxy belongs to a Claude Platform MCP tunnel (research preview) installed with the Anthropic Helm chart. He edits both settings in `values.yaml`, and the address stays as it was.

That outcome is expected. Fields under `gateway.config.*` pass through to the proxy configuration file, which makes that block the place to tune the proxy. Common adjustments there include `log_level`, `upstream.allowed_ips` and `upstream.tls`, so the logging change belongs at `gateway.config.log_level`.

Three fields are exceptions: the chart always sets `listen_addr`, `tls.cert_file` and `tls.key_file` itself. Values given for them in `gateway.config` have no effect, and he can remove his `listen_addr` entry.